Priya runs endpoint management for an engineering firm on Claude's Enterprise plan. Her colleagues want Claude on their iPhones, and she wants the firm's Microsoft Intune rules to govern the app. The fit is Claude for Intune, a managed version of Claude for iOS, paired with an Intune app-protection policy.

She builds the policy in the Microsoft Intune admin center. She selects "Apps" in the left navigation panel, then "Protection" under Manage apps, then "+ Create" and "iOS/iPadOS." In the Basics tab she enters a Name and clicks "Next." In the Apps tab she sets "Target policy to" to "Selected apps" and adds Claude for Intune by its bundle ID, `com.anthropic.claudeforintune`. She then configures the Data protection, Access requirements and Conditional launch settings as her firm needs. The policy should exist before anyone signs in, because Claude for Intune immediately signs out employees who have none.